Tomorrow's calendar holds five client meetings, and an advisor's usual preparation means clicking through several screens and opening each household's accounts separately. He wants the same answers in less time.

His firm custodies with Schwab Advisor Services, so the Schwab Advisor Services connector for Claude applies to him. The connector brings Schwab Advisor Center® information into Claude. According to its listing, it makes it easier for advisors to find answers, prepare for client conversations and stay on top of business activity. The method it describes is to "ask questions in plain language instead of navigating multiple screens or reviewing accounts one at a time." He would type his question to Claude in ordinary words. The listing presents the benefit as less time searching and more time on advice, client relationships and growing a practice, and it holds him responsible for verifying the responses.